January 2027 is when a retiring QuickBooks connector for Claude stops working. Before that, on Dec 22, 2026, it leaves the directory. Removal from the directory therefore comes first and the shutdown follows the next month. The connector on this schedule appears in the Claude marketplace under the name "[Retiring] Intuit QuickBooks".